MCP tunnels on Claude Platform are gated by an access request. The feature, which gives Claude a path to a Model Context Protocol (MCP) server in a private network, is in research preview there, and a developer has to request access to that preview in order to use it. This is the route for apps and agents built with the Messages API or Managed Agents. Claude Enterprise has its own access route through the Anthropic account team.